A podcast-production service maintains a folder of show-notes instructions and a dozen helper scripts for Claude. Its developer wrote a loop that walks the folder, opens every file and assembles the upload by hand.

Claude Platform has helpers that upload a whole directory as a custom Agent Skill, which is a folder containing `SKILL.md` plus scripts or resources. The Python SDK offers `files_from_dir()`, the Rust SDK offers `Upload::from_dir()`, and the CLI offers `ant apply`. In Python, the helper is imported from `anthropic.lib` and takes the directory path. Here it supplies the full file set for a new version of an existing Skill:

```python
from anthropic.lib import files_from_dir

client = anthropic.Anthropic()

new_version = client.skills.versions.create(
    skill_id="skill_01AbCdEfGhIjKlMnOpQrStUv",
    files=files_from_dir("show_notes_skill"),
)
```

A zip archive or individual file objects are the other upload forms.